Limited networking, a setting of a Claude Managed Agents environment, covers the web search and web fetch tools too. Without `allowed_hosts`, those two tools would return no search results or pages. For that reason, the quickstart configuration for the Anthropic Terraform provider (beta) disables both in its `anthropic_beta_agent` resource:

```hcl
tools = [
  {
    agent_toolset_20260401 = {
      configs = [
        { web_search = { enabled = false } },
        { web_fetch = { enabled = false } },
      ]
    }
  },
]
```